Create Service Account Workspace Member, the Claude API endpoint that adds a service account to a workspace, can be called with curl. This example assigns the `workspace_admin` role:

```bash
curl https://api.anthropic.com/v1/organizations/workspaces/$WORKSPACE_ID/service_accounts \
    -H 'Content-Type: application/json' \
    -H 'anthropic-version: 2026-10-21' \
    -H "Authorization: Bearer $ANTHROPIC_API_KEY" \
    -d '{
          "service_account_id": "svac_01SDCCSbTxrXDpWc1phhtcfK",
          "workspace_role": "workspace_admin"
        }'
```

Despite its name, the `$ANTHROPIC_API_KEY` variable must hold an OAuth access token with the `org:admin` scope, because Admin API keys are not accepted. The `anthropic-version` header is optional.